An IT administrator syncs the company's Zoom users into a staff directory each night, looking people up one at a time, and the job spends a call on every employee. According to the Zoom plugin's rate-limits reference in Anthropic's knowledge-work-plugins repository, the better approach is to batch operations: use Zoom list endpoints with pagination instead of individual fetches. Calling `getUser` for each of N users costs N API calls, whereas `listUsers({ page_size: 300 })` is 1 API call.

```javascript
// DON'T: Fetch users one by one
for (const userId of userIds) {
  const user = await getUser(userId);  // N API calls
}

// DO: Fetch users in batches
const users = await listUsers({ page_size: 300 });  // 1 API call
```

Replacing the loop with the list call leaves more of the account's rate limit for other work, since Zoom's limits are shared by all users and apps on an account.